# How to sign in to Claude for Government from Claude Code for the first time

These steps apply after your administrator has turned on Claude Code for your organization (it is in early access in Claude for Government) and placed managed settings on your device. You need Claude Code 2.1.336 or later.

1. **Clear an old claude.ai sign-in.** Run `claude auth logout` in a terminal, or use **Claude Code: Logout** in VS Code. Do this first, since signing out afterward also removes the gateway sign-in.
2. **Open the gateway screen.** Run `claude`. If you have used Claude Code on this device before, type `/login` at the Claude Code prompt. The **Cloud gateway** screen shows the gateway address, and **Enter** connects.
3. **Check the certificate.** On your first connection from a device, Claude Code displays the first 16 characters of the gateway's SHA-256 TLS certificate fingerprint and asks you to trust it. Compare it with the fingerprint your administrator published, disregarding colons and letter case.
4. **Approve in the browser.** The Claude for Government sign-in page opens in your default browser while a one-time code appears in the terminal. Sign in with your agency's identity provider, make sure the page's code matches the terminal's, and approve.
5. **Go back to the terminal.** If you see **Signed in to Cloud gateway as** and your email address, choose **Yes, continue**. **Connected to Cloud gateway** appears next, and Claude Code downloads your organization's settings and restarts to apply them.
6. **Answer the approval prompt, if shown.** Certain settings, such as a Telemetry endpoint, trigger **Managed settings require approval**, both the first time and whenever those settings change. Picking **No** exits Claude Code. Unattended runs like `claude -p` apply the settings with no prompt.